**Q: I changed one of the release scripts in claude-agent-sdk-python. Is there a documented way to test it without hitting the network?**

Yes. The anthropics/claude-agent-sdk-python repository includes a skill named `verify`, stored at `.claude/skills/verify/SKILL.md`. It explains how to drive the repo's build and release scripts end-to-end with no network access. The skill is intended for checking changes to four files: `scripts/download_cli.py`, `scripts/build_wheel.py`, `scripts/update_cli_version.py` and `scripts/_cli_version_validation.py`. If your edit touches any of those, the `verify` skill is the procedure to follow. It covers a sandbox harness built on stub executables, a list of flows worth exercising for the scripts, and a couple of gotchas that can mislead you during a run.